A real-estate listings startup lets a low-cost model draft market summaries with planning help from a smarter one. Before launch, the engineer has three questions: how often can the smarter model be asked, how long can its answer be, and can its prompt be reused?

The startup uses the Claude API's advisor tool (beta), in which an executor model generates most tokens and an advisor model gives guidance. The `advisor_20260301` definition accepts three optional fields that answer those questions:

- `max_uses` caps advisor consultations per request.
- `max_tokens` bounds the advisor's thinking plus text per call.
- `caching` controls caching of the advisor's own prompt.

The two numbers below are example values:

```json
{
  "type": "advisor_20260301",
  "name": "advisor",
  "model": "claude-opus-5-6",
  "max_uses": 3,
  "max_tokens": 2000,
  "caching": {"type": "ephemeral", "ttl": "5m"}
}
```